A release manager checks every deployment by hand and would like recurring agents to share the work. His director wants an example of how long another company needed to go from a trial to something running on a schedule.

Ripple, an early access customer of Claude Managed Agents for Amazon Bedrock, gave one in Anthropic's public preview announcement: "With Claude Managed Agents for Amazon Bedrock, we were able to move from initial testing to running scheduled release and post-deployment review agents in a matter of days."

Ripple also explained the goal behind the work. It said it was integrating AI agents into its engineering workflows to accelerate software development while maintaining control over security and approvals. The release manager can cite "a matter of days" as Ripple's own account of its experience with the AWS-operated service.